Fund recommendations, NAV or IRR forecasts and simulated allocation changes are all outside what an advisor gets from the alternatives brief in Claude for Financial Advisors, a plugin from Anthropic. What the advisor does get is a set of flags covering cash required for capital calls, how the alternatives share of the portfolio compares with its target, concentration, concentration of unfunded amounts, and as-of data that has gone stale. Each number names the platform that supplied it. These are the terms on which the alts-brief skill operates.